The head of a very busy service desk keeps finding the same request filed twice, and her staff spend time spotting and combining the copies by hand. She wonders whether an AI agent could do it accurately enough. Anthropic's Zendesk case study describes a comparable case. One Zendesk customer that handles more than 14 million service requests a year automated duplicate merging with Zendesk's custom agents, the Claude-powered agents that Zendesk customers create for work specific to their business. The merging reached 99% accuracy. That figure belongs to one customer and was measured in its pilot, so it describes that trial and not every Zendesk customer.